**Questions about where the Binder Gauntlet sample data comes from**

*What is the sample?*
It is the folder `binder-gauntlet/sample` in Anthropic's life-sciences repository on GitHub. It sets up the IgV domain of human PD-L1 as a public target on which to try a first de novo miniprotein binder design run.

*Does the repository contain the sequences and structures?*
No. Nothing is redistributed, and each user fetches the files from the Protein Data Bank (PDB) and UniProt. The sample's README adds that none of the sequences or structures originates with a customer, a sponsor or an unpublished source.

*Which terms apply to the downloads?*
Those of the databases themselves. PDB archive data carries the CC0 1.0 public-domain dedication, and UniProt uses Creative Commons Attribution 4.0.

*How is the target sequence derived?*
The full-length human PD-L1 sequence comes from UniProt Q9NZQ7 and is saved as `target/Q9NZQ7.fasta`. The fetch script then cuts out residues 18–132, the IgV domain of 115 residues, and saves the slice as `target/construct.fasta`. All candidate binders are refolded against that chain.

*Are the control structures public too?*
Yes. The files in `controls/` come from four PDB entries: 1BRS, 6DG6, 3MZW and 5GRJ. In that order they are barnase–barstar; Neoleukin-2/15, a published de novo miniprotein whose partner is an unrelated human cytokine receptor; an affibody in complex with an unrelated human receptor; and PD-L1 bound to the Fv of a second approved antibody, the first being the one whose Fab appears in target entry 5X8L.